**Allow "Always allow" for connector tools** is an organization setting for Claude Cowork on Team and Enterprise plans where members still see Chat and Cowork as separate options. It sits in **Organization settings > Capabilities** and controls whether members can skip per-task approval for connector tools that can make changes. The setting is off by default, so members approve those write tools task by task until it is turned on.